A composer decides whether to use AI by mood. On one commission she tries it, on a similar one she refuses, and she cannot explain the difference even to herself. She would like a repeatable order of reasoning.

Claude Academy's AI Fluency for Creative Work course teaches such an order, which it calls the analytical flow. She begins by articulating her practice, putting how she works into words. Next she analyzes her work using the course's lenses. Then she applies what the course calls Delegation and Diligence to reach a decision.

The flow is not meant to produce one verdict for everything she makes. It lands at different outcomes for different pieces of work, so two of her compositions can end with two different documented decisions. The "Putting It All Together" lesson shows the whole sequence in a 12-minute video.